**When the Auto mode review returns nothing through the gateway**

A Claude Desktop session can ask the provider to review an Auto mode action and receive no result. Either something in the review was lost in transit or the provider sent nothing back. Start with the LLM gateway's traffic in both directions, checking that the `dangerous-tool-use` beta value, `safeguards`, `safeguard_results` and each `tool_use` ID went through unchanged. A gateway that proves clean shifts the case to the `server_unsupported` steps, such as using a provider and model that run the review. The diagnostic report logs this outcome as `no_verdict` with the reason `server_no_result`.